A technical lead has Claude Code hand parts of a refactor to helpers that run in the background. On an older version, those helpers were refused whenever they needed approval, and he never got the chance to say yes.

Claude Code 2.1.186 changed how background subagents handle permissions. Instead of auto-denying, they now surface their permission prompts in the main session, where he is working.

The dialog shows which agent is asking, which helps when several subagents are running at once. Pressing Esc denies just that tool. On 2.1.186 or later, he can stay in the main session, read each request together with the name of the agent behind it, and approve it or press Esc to refuse that one tool.